A budget planning officer at Syracuse University told Jeff Rubin's team that what used to take him hours he now did in minutes with Claude. Rubin, the university's Senior Vice President and Chief Digital Officer, relayed the story in Anthropic's customer Q&A. One of Rubin's colleagues asked the officer whether he had gone home early. The officer said no; he got more work done.